The Citations feature of the Claude API includes custom content documents, and `search_result` blocks in the Messages API follow their model. In both, the developer supplies content already divided into text blocks, that division fixes where citations can begin and end, and a citation points to the blocks by index. For search results, those indices are `start_block_index` and `end_block_index` on a `search_result_location` citation. Smaller, focused blocks lead to finer boundaries, while one combined block means the full text is returned each time.